**Q: I'm fairly new to this. I had Claude fire off lots of little updates to another Claude Code session on my machine, one after another, and suddenly the sends were being refused. Did I break something?**

You reached a built-in limit of cross-session messaging, the feature Claude uses to pass text between your Claude Code sessions. Once a rapid burst of messages to one session on the same machine reaches what that session's inbox accepts, Claude Code refuses further sends. The refusal happens in the sending session.

The refusal names the burst and tells Claude what to do next: batch the remaining content into one message, or wait. If you batch, remember the separate size cap, since a same-machine message is refused once its serialized form passes about a million characters.